Anthropic's dcf-model skill, part of the financial-services repository's model-builder plugin, splits capital expenditure (CapEx) into two kinds when building free cash flow for a discounted cash flow valuation. Maintenance CapEx sustains current operations and is about 2-3% of revenue. Growth CapEx supports expansion and adds a further 2-5% of revenue. The skill instructs Claude that total CapEx should align with the company's growth strategy.